Cloud platform use of Claude has its own guidance for user profiles, the feature that lets Anthropic tell apart the traffic of each end customer (a customer who uses Claude through your product or platform). If you use Claude through a cloud platform, start with "Use user profiles on a cloud platform". If you also plan to offer zero data retention (ZDR) to end customers, first ask your account team whether you can.